**A question appears before the final check**

Having clicked **I've granted access** in Anthropic's Verification Portal, a developer at a crossword-publishing company expected to go straight to verification. The portal asked what the Google Cloud project is used for instead.

This is a normal part of linking a cloud account. For an AWS account or a Google Cloud project, the portal can ask it after verification access is granted and before you click **Verify**. There are two answers:

* **Internal use:** assistants, coding help, or data analysis for you or your team
* **Customer use:** a product or service that people outside your business use, even if it's free or end users can't prompt the model

Answer accurately the first time. You can't change it yourself later and need Anthropic support for that, and some access levels work only with **Internal use**.